Planners, marketers and ops (operations) teams are the people Blackthorn names as the intended users of its MCP server for Claude, specifically those who run events on Blackthorn's Salesforce-native package. The server gives Claude tools for working with those events in Salesforce. It is listed in the Claude marketplace under the name Blackthorn Forge MCP for Native Salesforce Event Management.